An inclusion proof shows that an Access Transparency event served by the Activity Feed is in your organization's transparency log (beta, Compliance API). For each new event, rebuild its leaf entry under every leaf version that applies, hash each entry, and fetch the proof. Starting from each leaf hash at the event's index, walk the audit path up to the checkpoint's root hash. A single leaf hash that reproduces the root is enough for the event to verify. If none reproduces it, the event you were served differs from the one the log committed.